**How to combine prompt caching with Resumable Messages on Claude Models on Google Cloud (Google managed)**

Resumable Messages is a beta feature (header `resumption-2026-10-08`) that lets a turn span several requests. A paused response returns a resumption token, and a resuming request sends it back. If the application also uses prompt caching on the Google-managed platform, follow these steps.

1. **Check how requests are sent.** The Python, Go, Java and PHP SDKs follow step 3. Other requests follow step 2.

2. **Order the request body.** Put `messages` ahead of `resumption`, and ahead of any other top-level field whose value changes during the turn. Do this for every request body in the turn, including the first. As an example, if a resuming request raises `max_tokens`, that field has to come after `messages`.

3. **With the Python, Go, Java or PHP SDK, hold the output limit constant instead.** These SDKs don't use the ordering rule. Choose one value and send it on all requests of the turn:

   | SDK | Name of the field |
   |---|---|
   | Python | `max_tokens` |
   | PHP | `maxTokens` |
   | Java | `.maxTokens()` |
   | Go | `MaxTokens` |

4. **Resume from the same Google Cloud project.** On this platform the project replaces the organization and the workspace in a token's scope. A token that one project received can't be used by another. It also expires 24 hours after the response that returned it.

5. **Leave message threads out of the design.** The Google-managed platform doesn't offer them. Enabling Resumable Messages doesn't add them, and disabling it doesn't either.